**New to this. When I read roles with the Anthropic Terraform provider's `anthropic_beta_rbac_roles` data source, what fields come back for each role, and do any of them tell me when it changed?**

Every entry in the `items` list has five read-only attributes:

- `created_at`: when the RBAC Role was created
- `display_name`: the role's name
- `id`: the role's ID
- `source`: whether the role is built-in or custom
- `updated_at`: when the role was last updated

For changes, look at `updated_at`. Both `created_at` and `updated_at` are strings holding RFC 3339 datetimes. `display_name` and `id` are strings too, while `source` is a set of nested attributes.